**I found invites at `client.organization.invites` in Anthropic's Python SDK, so groups must be right beside them. Why can't I see them there?**

Look one level over: the Python SDK puts Claude Enterprise groups in the beta namespace. `client.beta.organization.rbac_groups` offers `retrieve`, `create`, `update` and `delete` for the group itself, and the nested `client.beta.organization.rbac_groups.members` offers `list`, `add` and `remove` for its membership.

```python
client = anthropic.Anthropic()

group = client.beta.organization.rbac_groups.retrieve("rbac_group_01UvWxYzAbCdEfGhIjKlMn")
members = client.beta.organization.rbac_groups.members.list(
    "rbac_group_01UvWxYzAbCdEfGhIjKlMn", limit=100
)
```

These calls go to the Admin API and need an Enterprise Admin API key, with `read:rbac_groups` for reads and `write:rbac_groups` for changes. Claude Console organizations don't have group endpoints.